A major supplier has refused to approve the transfer of its contract, and the chief financial officer asks Raj, the general counsel, whether the company now has a claim under the deal documents. Raj wonders if the tool tracking the consents will tell him.

The integration-management skill in Anthropic's corporate-legal plugin does not advise on indemnification claims or on breach of the purchase agreement (PA). When a consent is refused or a deadline is missed, it flags the situation. The legal analysis of the consequences is, in the skill's words, "the attorney's call."

Once Raj records the refusal with `--update`, the summary shows a flag of this form:

```
CON-007 [Counterparty]: refused — PA obligation may be unmet. Consider:
outside counsel review of indemnification claim. ⚠️
```

The flag says only that the obligation may be unmet. Whether a claim exists is for Raj or outside counsel to work out.